# Signing in to Claude Code: the URL, the code and the reset

Claude Code's login passes between the terminal and a browser. The terminal supplies an OAuth URL, the address of the sign-in page, and the browser can supply a login code that you paste back. Several common failures come from one of these two handoffs.

**Getting the URL to a browser.** When no browser opens automatically, pressing `c` copies the OAuth URL to the clipboard so that you can paste it into a browser yourself. The same key helps in a narrow terminal or an SSH terminal, where the URL wraps across lines and can't be clicked. Remote and SSH sessions add a further complication: the browser may open on the wrong machine. In that case, copy the URL shown in the terminal and open it in the browser on your local computer.

**Getting the code back to the terminal.** Two messages concern the code.

- `That doesn't look like the full code` calls for copying the entire login code from the browser and pasting it again. The code has a `#` in the middle, and that character is part of it.
- `OAuth error: Invalid code. Please make sure the full code was copied` means either that the code expired or that it was truncated during copy-paste. Press Enter to retry, and finish the login quickly once the browser opens.

**When the cause is unclear.** A clean re-authentication resolves most login failures that have no obvious explanation. It has three steps. Run `/logout`, which signs you out completely. Close Claude Code. Start it again with `claude` and go through authentication from the beginning.